**D5 and D7 in the 8D: fixing a problem versus stopping a class of problems**

An 8D is a problem-solving report organized into eight disciplines, numbered D1 to D8. Many customers, especially in automotive and aerospace, require the format by contract. The root-cause-capa skill in Anthropic's Claude for Manufacturing plugin drafts these reports, and its 8D reference separates two disciplines that can look alike.

D5 holds the chosen corrective actions. Each one addresses the root cause stated in D4 and names the link in the causal chain that it breaks. D7 is the discipline for preventing recurrence. The reference states the difference in two sentences: "D5 fixes this problem. D7 stops the class of problem."

A D7 entry is therefore a system-level change. The skill's reference describes it as "the change that means the mechanism cannot reach a part again," and offers three examples:

- incoming hardness verification on the material involved
- a controlled-print process
- a calibration alarm that actually fires

Each example targets the route by which a failure reaches production. A controlled-print process answers the case where two revisions of a print were in circulation and the shop copy was uncontrolled. A working calibration alarm answers the case where calibration lapsed and nothing flagged it.

One condition adds a further duty to D7. A CAPA is a corrective and preventive action, and the recurrence check may turn up an earlier CAPA that failed. When it does, the skill instructs Claude that D7 must address why the earlier fix did not hold. Writing the earlier fix into D7 a second time does not meet that instruction.